Engineers at a robotics startup rotate between the hardware and software teams every few months. The startup's Claude Enterprise (claude.ai) organization has a group for each team, and the developer behind the internal staffing app wants a transfer in the app to move the person between those groups.

The Admin API's group member endpoints do this with a remove and an add. To take someone out of the old team, call `DELETE /v1/organizations/rbac_groups/{rbac_group_id}/members/{user_id}` with the old group's ID. To place them in the new team, call `POST /v1/organizations/rbac_groups/{rbac_group_id}/members` with the new group's ID. A `GET` on that same `/members` path reads the roster, so the app can confirm the result.

The app uses an Enterprise Admin API key with `read:rbac_groups` for group `GET` requests and `write:rbac_groups` for group `POST` and `DELETE` requests. Group endpoints are not available to Claude Console organizations.